**I already have an Admin API key for our organization. I assume that's enough to at least list or read service account members of a workspace in the Claude API, even if writes need something stronger?**

No, it isn't enough, even for reads. The Claude API's Service Account Workspace Member endpoints refuse Admin API keys across the board, and the read operations get no exception. List, Create, Get, Update and Delete all share one requirement: an OAuth access token with the `org:admin` scope. So a `GET` on `/v1/organizations/workspaces/{workspace_id}/service_accounts` needs the same credential as a `DELETE` on a single member. You can obtain that token by running `ant auth login --scope org:admin` or through a workload identity federation rule.